**Is the context manager line safe to delete from Claude tracing code?**

*Trimming our OpenTelemetry bootstrap file. We use the Anthropic TypeScript SDK and already set a provider and a propagator, so `setGlobalContextManager` looks redundant to me.*

Keep it if you want SDK spans to appear as children of your application's spans, because the context manager is the piece that allows that nesting. The class is `AsyncLocalStorageContextManager`, exported by `@opentelemetry/context-async-hooks`, and you register it through the `context` object from `@opentelemetry/api`:

```typescript
import { context } from "@opentelemetry/api";
import { AsyncLocalStorageContextManager } from "@opentelemetry/context-async-hooks";

context.setGlobalContextManager(new AsyncLocalStorageContextManager());
```

The propagator has a different job: the SDK uses it to send the `traceparent` and `baggage` headers.